**Does the corporate-legal matter-workspace skill check for conflicts when I open a matter, or purge old files when I close one?**

It does neither, and both are listed among the things the skill does not do. In the corporate-legal plugin of Anthropic's claude-for-legal repository, conflicts are treated as the job of the practitioner or the firm. The intake interview that runs for a new matter simply records what you declare, with no conflicts check behind it. Retention isn't enforced either: closing a matter archives its folder under `matters/_archived/<slug>/` instead of deleting it. Retention policy is stated to be out of scope for the skill.